**`add_user_message` and `add_assistant_message` (Python helpers)**

`add_user_message` and `add_assistant_message` are two Python helper functions defined in Claude Academy's "Building with the Claude API" course. Each takes a `messages` list and a `text` value and appends one dictionary to the list. The first sets `role` to `"user"`, the second sets it to `"assistant"`, and both put the text under `content`.

```python
def add_user_message(messages, text):
    user_message = {"role": "user", "content": text}
    messages.append(user_message)

def add_assistant_message(messages, text):
    assistant_message = {"role": "assistant", "content": text}
    messages.append(assistant_message)
```